**One agent sequences the team and writes the result**

A developer who wants one agent to hand out pieces of a job, run helpers in sequence, and then author the final document can do this in Claude Managed Agents (beta). The helpers are specialist subagents, each handling one part of the work, and the agent in charge is the coordinator. The mechanism that links them is the `multiagent` coordinator config. A complete walkthrough, which produces a sales proposal for a fictional company named Northstar, appeared in the Claude Cookbook on May 3, 2026 under the title "Multiagent: coordinate a specialist team."